End customers who reach Claude through a product raise two Messages API coding tasks, and the `claude-api` Agent Skill has a subcommand for each. Creating user profiles and attributing requests to those customers is the job of `/claude-api user-profiles`, found in the skill bundled with the latest Claude Code version. Checking in code who is eligible for zero data retention (ZDR) is the job of `/claude-api customer-zdr-eligibility`. That second subcommand also requires the latest Claude Code, and a cloud platform, a Claude apps gateway, or disabled telemetry each makes it unavailable.